**Q: I figured anything multi-step with Claude should be an agent. My app only offers users a few fixed actions, though, and I know the steps for each. Still an agent?**

No, that situation calls for a workflow. When building with the Claude API, choose a workflow when you can picture the exact flow or steps Claude should go through to solve a problem, or when your app's UX constrains users to a set of tasks. Your app meets both conditions, and either one is enough. A workflow is a series of calls to Claude that follows predetermined steps. An agent, where Claude gets a goal and tools and finds its own route, suits cases where you're unsure what task or parameters you'll give it.